# Incident checklist: hard-to-see problems on older Claude Agent SDK for Python versions

Several problems in the Claude Agent SDK for Python were addressed by specific releases. Compare the installed version against each entry.

**A skill never activates and nothing is reported.** Inspect the names in `ClaudeAgentOptions.skills`. Before 0.2.129, leading whitespace or a leading `/` produced a rule that could never match, which silently disabled the skill. Version 0.2.129 made this an explicit `ValueError` at connect time. It was a breaking change, and it also rejected names with surrounding whitespace, parentheses, commas, control characters, surrogate code points or the wildcards `*` and `:*`.

**Calls to `web_search` or `advisor` are absent from messages.** These are server-executed tools. Their calls and results were silently dropped until version 0.1.65 surfaced them through two content block types, `ServerToolUseBlock` and `AdvisorToolResultBlock`.

**`claude` processes remain after the application exits.** The SDK runs the CLI as a subprocess. Version 0.1.74 registered an atexit handler so that live CLI subprocesses are terminated when the parent exits, which stopped orphans from leaking.

**Logs show that a query failed but not the HTTP status.** Version 0.1.76 added `api_error_status: int | None` to `ResultMessage`. It exposes the status code of the failing API call, for example 429, 500 or 529, as a safe-to-log field for classifying failures when `is_error=True`.

```python
def log_failure(result):
    if result.is_error:
        print("api_error_status =", result.api_error_status)
```

The value can be `None`, so code that compares it should allow for that.